**How to choose an Anthropic C# SDK version for organization and workspace tooling**

An administration tool written in C# touches organizations, workspaces and user profiles. These steps match each task to the Anthropic C# SDK release that introduced it.

1. **Identify the workspace behind a response.** Version 12.41.0 (2026-08-19) added client helpers for accessing the workspace ID in response headers. It was also the release in which the Files and Skills APIs became generally available and the computer use and browser use toolsets appeared.
2. **Call organization endpoints.** Support for Organization API endpoints was added in 12.43.0 (2026-08-26), alongside the `updates` thinking display mode, a beta.
3. **Page through rate limits.** Pagination on organization rate limit list endpoints came with 12.45.0 (2026-09-01).
4. **Work with organization compliance settings.** The Admin API support for them was added in 12.45.0, and named types for their state were added in 12.46.0 (2026-09-04).
5. **List user profiles.** Version 12.45.0 added `external_user_onboarded_at` to user profiles and allowed the list to be sorted by name with `order_by=name`.
6. **Use multi-workspace credentials.** The `workspace_id` request option for these credentials was added in 12.46.0.

The two workspace features are easy to confuse. The 12.41.0 helpers concern the response, where they read the ID from headers, whereas the 12.46.0 `workspace_id` option belongs to the request.

A tool that performs all six tasks needs 12.46.0 or later. That version also raised the limit on Managed Agents vault refresh tokens to 8192 characters.